`ant profile list` prints the profiles known to `ant`, the Claude API CLI, and marks the active one with `*`. Run it ahead of a privileged login, because any `ant auth login` that names a profile makes that profile active. When the login is done, hand the marked name to `ant profile activate`. If nothing was marked, or the privileged profile itself was, activate some other profile from the list.

```sh
ant profile list
# privileged login happens here
ant profile activate <profile>
```